A Claude conversation that needs no current information can go without web search, and the user can ask Claude not to search. Likewise, a connected app that plays no part in the chat can be switched off. Both choices leave more of the context window, Claude's working memory for one conversation, free for other content and make usage limits go further. The reason is the heavy token use of tools and connectors.